**Where a Workspace's geo settings appear in the Claude API**

The geo values of a Workspace are grouped in one object in the response when the Workspace is retrieved by ID. In the example response, `"us"` is the value of `workspace_geo`, `"global"` is the value of `default_inference_geo`, and `"unrestricted"` is the value of `allowed_inference_geos`. The object holding those three fields is called `data_residency`, and it is part of the Workspace that the Claude API's beta Get Workspace endpoint returns.